**Worked example: one query through summary-indexed search**

This example traces a question through the Python code of the Claude Cookbook guide to Retrieval Augmented Generation (RAG), published July 2, 2024. The database `level_two_db` is a loaded `SummaryIndexedVectorDB`, a vector store whose chunks each carry a Claude-written summary. The similarity scores below are made up for illustration.

```python
results, context = retrieve_level_two("How do I set my API key?", level_two_db)
```

**Step 1: embed the query.** Inside, `retrieve_level_two` calls `db.search(query, k=3)`. The method looks for the query text in the `query_cache` dict. The question is new, so it is embedded with Voyage AI's `voyage-2`, the model that embedded the documents, and the vector is stored under that text.

**Step 2: score and sort.** The call `np.dot(self.embeddings, query_embedding)` yields one score per chunk, and the chunks are ordered from highest to lowest. Suppose that the best three score 0.84, 0.79 and 0.71.

**Step 3: apply the threshold.** The default `similarity_threshold` is 0.75, so the third chunk is rejected. Two results come back even though `k` is 3. Each is a dict with a `similarity` value and a `metadata` value. Before returning, `search` calls `save_db()`, which writes the updated cache to disk.

**Step 4: build the context.** Because the class stored whole chunk items with `self.metadata = data`, every `metadata` value already includes `chunk_heading`, `text` and `summary`. The function writes those three fields inside `<document>` tags for each result and joins the blocks, so `context` holds two document blocks and `results` holds the two dicts.

**Step 5: repeat the question.** Sending the identical string again finds it in `query_cache`, and Voyage AI is not called for it a second time.